**What knobs does `clear_tool_uses_20250919` have, and is anything off limits to it?**

Tool result clearing, part of the Claude API's context editing beta (header `context-management-2025-06-27`), takes five options:

- `trigger` sets when clearing activates, with a default of 100,000 input tokens.
- `keep` sets how many recent tool use/result pairs remain, with a default of 3.
- `clear_at_least` sets a minimum number of tokens to clear per activation and has no default.
- `exclude_tools` names tools that are never cleared and has no default.
- `clear_tool_inputs` decides whether call parameters are cleared along with results, and it defaults to `false`.

One category stays out of reach however you set them. A tool call that you answered with `status: "running"` is not cleared by any of the five options, and neither are that call's results.